**A bad character in a bearer token variable**

Suppose `CLAUDE_CODE_OAUTH_TOKEN` or `ANTHROPIC_AUTH_TOKEN` holds a bearer token with a stray line break or a zero-width space in it. HTTP headers can't carry such characters, so Claude Code, when connecting to the Claude API directly or via an LLM gateway, refuses to send the request. The error it displays in that situation begins `Invalid auth token · Fix external auth token`, followed by a description of the problem.